Building and testing complex models, conducting research, pressure-testing inputs and assumptions, and exploring multiple business scenarios are the tasks for which teams at Bain & Company use Anthropic's Claude. The products involved, as listed when Bain and Anthropic announced their partnership on August 25, 2026, are Claude for Excel, Claude for Microsoft 365, Claude Code, Claude Cowork, and Claude.ai.